To tell an ATAC-seq pipeline which paired-end read files belong to which condition, each replicate gets one CSV row. Two replicates of a treatment both use the name `TREATMENT` under `sample` and are told apart by the integers 1 and 2 under `replicate`, while `fastq_1` and `fastq_2` give absolute paths to the R1 and R2 files. No column may be omitted, and R2 is mandatory.

```csv
sample,fastq_1,fastq_2,replicate
TREATMENT,/path/to/treat_rep1_R1.fq.gz,/path/to/treat_rep1_R2.fq.gz,1
TREATMENT,/path/to/treat_rep2_R1.fq.gz,/path/to/treat_rep2_R2.fq.gz,2
```

This is the samplesheet format for nf-core/atacseq 2.1.2 in the bio-research plugin's reference (anthropics/knowledge-work-plugins).